# Lab exercise: repair a batch submission

**Setup.** You have a working `/v1/messages` client that streams long reports from `claude-opus-5-6`. Your task is to run new reports through the Message Batches API with Resumable Messages, the beta Claude API feature that lets a paused turn continue from a token. A colleague's draft `params` for one request follows, with `messages` omitted:

```json
{
  "model": "claude-opus-5-6",
  "max_tokens": 32768,
  "server_timeout_minutes": 30
}
```

**Task 1: enable the feature.** Two settings are required, and they live in different places. The batch creation call carries the `resumption-2026-10-08` beta header, for every batch you create; with the SDK, that means calling the beta batch methods. Each request you might want to resume carries its own switch in `params`.

**Task 2: remove what a batch can't take.** A batch request can't set `server_timeout_minutes`. At the default server timeout the request might run on instead of stopping, and if it does pause, you resume it in the ordinary way. The repaired draft:

```json
{
  "model": "claude-opus-5-6",
  "max_tokens": 32768,
  "resumption": { "type": "enabled" }
}
```

**Task 3: build the follow-up.** One report has paused twice. Its next request, in a new batch, carries the token:

```json
"resumption": { "type": "enabled", "token": "Er0BCkYIBxgC..." }
```

Finish `messages` with a single `assistant` message holding the `content` blocks of both responses, because Claude needs its earlier output to carry on. Had neither response completed a block, you would add no message.

**Task 4: drop the streaming habit.** The old client streamed its requests. Batches have no streaming support, so the follow-up request must not be streamed.